**For caching and batch I can multiply spend by a rate. What's the equivalent method for a cheaper Claude model or a lower effort setting?**

Take the tradeoff curves that Anthropic publishes on its Cost Optimization page and apply them to the biggest spend concentrations in your Claude API workload. The output is a range, not a point.

Effort and model choice exchange cost for intelligence, and the quality cost on your task stays unknown until an eval runs. A cheaper model that fails still bills its tokens and then the retry, so cost per completed task may fall less than the token price suggests. Use a freshly fetched copy of the page for per-model figures; without one, label the lever only as largest, medium or small.